`environment_token_minted` is the Compliance API activity type for the generation of an environment access token, which the Claude Console calls an environment key. `environment_token_revoked` records that such a token was revoked. Changes to the environment itself use four other types in `GET /v1/compliance/activities`: `environment_created`, `environment_updated`, `environment_archived` and `environment_deleted`. Archiving and deleting are therefore reported under different names.